An on-call runbook for a call-center outsourcer's ticket-triage add-on currently says, "If a release goes badly, rebuild the old commit and upload it again." The developer maintaining the runbook would like a single step that works in both directions.

The Plugins API for Claude Enterprise organizations provides one. A plugin has a version history, and this call chooses the version members are served:

```http
POST /v1/organizations/plugins/{plugin_id}
```

Choosing an earlier version is a rollback, and choosing a later one is a promotion.

The same path answers to two other methods, so the runbook should spell the method out. `GET /v1/organizations/plugins/{plugin_id}` looks the plugin up, and `DELETE /v1/organizations/plugins/{plugin_id}` deletes it. All three need an Enterprise Admin API key: the lookup accepts the `read:plugins` scope, while the `POST` and the `DELETE` accept `write:plugins`.